Linked billing (beta) in Omni Analytics means that Anthropic bills a customer for Claude usage there, once a directly billed Claude Platform organization has been linked. The customer can use an existing Anthropic commitment or pay as you go. Two limits apply: some credits can't be used, and any subscription that Omni Analytics charges is billed separately.